A build engineer named Tomás is writing the onboarding checklist for a team that is starting to use the TypeScript Agent SDK. His draft has two steps: install Claude Code on each Mac, then install the npm package. He wonders whether the first step is really necessary.

Usually it isn't. The TypeScript Agent SDK (`@anthropic-ai/claude-agent-sdk`) ships with a native Claude Code binary for the platform on which it is installed. The binary arrives as an optional dependency, a platform-specific package such as `@anthropic-ai/claude-agent-sdk-darwin-arm64` for macOS on Apple Silicon. Most installs therefore need no separate Claude Code install, and Tomás can cut his checklist down to `npm install @anthropic-ai/claude-agent-sdk`.

He keeps one caveat in the document. A package manager that skips optional dependencies won't fetch the binary, and in that case a separately installed `claude` binary is needed, with the `pathToClaudeCodeExecutable` option pointing to it.